**The Zoom plugin's `rest-api` skill has an examples folder. I figure I shouldn't copy Revenue Accelerator paths from there and should use the reference file instead. Is that how it's intended?**

Yes. In the partner-built Zoom plugin for Claude, `revenue-accelerator.md` is the file meant for endpoint discovery and inventory. Its HTTP methods and paths are generated from the `paths` object of the official Zoom API Hub, which is why it serves for looking up what exists in the Zoom Revenue Accelerator API. The same file says the skill's `../examples/` folder is for orchestration patterns and is not the canonical source of path names. So an example is where to look for a pattern, and the exact path, such as `/zra/conversations/{conversationId}/comments`, should come from the inventory.